**`openssl req` and `openssl x509 -req` for the tunnel's server certificate**

`openssl req` makes the key and certificate signing request (CSR), and `openssl x509 -req` signs it for 90 days with your CA. This pair issues the server certificate in the manual flow for MCP tunnels on Claude Platform (research preview), with extensions read from `data/tls.ext`.

```bash
openssl req -newkey rsa:2048 -nodes \
  -keyout data/tls.key -out /tmp/server.csr \
  -subj "/CN=${TUNNEL_DOMAIN}"
openssl x509 -req -in /tmp/server.csr \
  -CA data/ca.crt -CAkey data/ca.key -CAcreateserial \
  -out data/tls.crt -days 90 \
  -extfile data/tls.ext
chmod 644 data/tls.key
```

The last line adds the world-read bit, without which the non-root proxy container (UID 65532) cannot open the host-owned key on the bind mount.